While reviewing API access logs, Ingrid, an auditor at an engineering consultancy, searches for a request about a file that Claude generated. The file's ID appears nowhere, although she knows the request was sent.

The ID is masked on purpose. In the Compliance API's `compliance_api_accessed` activity, which is generated for each Compliance API request, `url` holds the full requested URL with any query string, except that a generated file's ID is replaced with:

```
claude_gen_file_redacted.{chat ID}.{hash}
```

The hash is the hex SHA-256 of the whole `claude_gen_file_` ID. Since Ingrid has the original ID, she can hash the entire string with SHA-256, write the result in hex, and search the `url` values from `GET /v1/compliance/activities` for it. The match is not always possible: the hash, or both the chat ID and the hash, are left out when they cannot be read from the ID that was sent.